`anthropic_beta_environment` declares a Managed Agents environment in the Anthropic Terraform provider (beta). Its `config` argument nests type-keyed maps, so a cloud environment with limited networking reads as `cloud`, then `networking`, then `limited`:

```hcl
resource "anthropic_beta_environment" "dev" {
  name   = "my-dev-env"
  config = { cloud = { networking = { limited = {} } } }
}
```

Three further settings, `allowed_hosts`, `allow_package_managers` and `allow_mcp_servers`, are left out by default in this pattern. Each one is added only if the agent's job needs it.